A travel-planning chatbot refreshes the current date inside its system prompt on every turn. Since moving to Claude Fable 5.2, later turns fail with a 400 error, and the client's automatic retry loop gets the same error each time.

The request is failing the prefix check. With Claude Fable 5.2, a `thinking` block, which holds the model's reasoning, is valid only against what preceded it: the `system` prompt, the `tools`, and the earlier messages. Alter any of these and then send the block back, and the API responds with a 400 error. Resending an identical body can't help, since the mismatch is inside that body.

The chatbot should leave `system` and `tools` fixed for the session and only append to its history. Updated instructions can go in a mid-conversation system message, on platforms where those are available.